A wall screen in a commercial greenhouse shows what the irrigation agent is doing, and it loses its feed whenever the agent has been quiet for ten minutes. The developer raised `limits.stream_idle_timeout` on the self-hosted Claude Managed Agents server, and the feed still drops.

That was the wrong one of two similarly named settings. `limits.stream_idle_timeout` applies to a model call whose response delivers nothing. The screen is a client holding an event stream, the connection that carries a session's events, and a different setting controls it: `limits.event_stream_idle_timeout` (`CMA_LIMITS__EVENT_STREAM_IDLE_TIMEOUT`). The server closes a client's stream once it has gone that long without an event, and the default is `10m`.

The fix is a longer value, such as `limits.event_stream_idle_timeout: 30m`, followed by a server restart. Zero can't be used to switch the timeout off, because the value must be greater than zero.